The upload of a town council's meeting minutes succeeded, and a local news app's C# backend now holds an identifier. The developer tried typing that identifier into the prompt text, but what she wants is a message that actually carries the PDF along with her instruction.

With the Claude Files API, a stored file enters a Messages request as a document content block. In the Anthropic C# SDK, she sets a `UserMessageParam`'s `Content` to a `List<ContentBlockParam>`. One entry is a `DocumentBlockParam` whose `Source` is a `FileDocumentSource` with the `FileID`; another is a `TextBlockParam` with the request. Below, `meta` is the `FileMetadata` returned by `client.Files.Upload`.

```csharp
var message = await client.Messages.Create(new MessageCreateParams
{
    Model = "claude-opus-5-6",
    MaxTokens = 1024,
    Messages =
    [
        new UserMessageParam
        {
            Content = new List<ContentBlockParam>
            {
                new DocumentBlockParam { Source = new FileDocumentSource { FileID = meta.ID } },
                new TextBlockParam { Text = "Summarize this document." },
            },
        },
    ],
});
```

This needs SDK 12.41.0 or later and no beta header.